**`system.message` as a mid-session steering event**

`system.message` is one of the events an application can send into a Claude Managed Agents session (beta, header `managed-agents-2026-04-01`). Its job is to update the agent's system-level guidance once the session is already under way. Three typical payloads are a new persona for the agent to take on, a revised set of constraints, and context that the application looked up at runtime. The event depends on model support: the agent's primary model must support `system.message`, or the API rejects it.